A travel-planning service uses several Claude models for different tasks. The team wants refused requests to move to another model without paying again to cache the chat, and needs to know which models this covers.

The matching feature is fallback credit on Claude Platform, in beta under the header `fallback-credit-2026-07-01`. A retry that sends the refusal's credit token is billed at cache read prices. Ten models are listed as supported:

- Fable: `claude-fable-5-2`, `claude-fable-5-1`, `claude-fable-5`
- Mythos: `claude-mythos-5-2`, `claude-mythos-5-1`
- Opus: `claude-opus-5-6`, `claude-opus-5-5`, `claude-opus-5`
- Sonnet: `claude-sonnet-5-6`, `claude-sonnet-5-5`

The team can compare its model IDs with this list. An itinerary builder that sends its requests to `claude-opus-5-5` or `claude-sonnet-5-6`, for example, is using a model on it.